**Reviewing a PR that moves `com.anthropic:anthropic-java` to 3.0.0 but leaves `anthropic-java-mcp` alone. Approve?** The goal is Claude API version `2026-10-21`.

Ask for a change first. The core version is correct: `com.anthropic:anthropic-java` 3.0.0 is the first Java SDK version that uses `2026-10-21`. But version 3.0.0 of `anthropic-java-mcp` goes with it and belongs in the same upgrade. While reviewing, check the build file for the other companion artifacts that follow this rule: `anthropic-java-bedrock`, `anthropic-java-vertex`, `anthropic-java-aws`, `anthropic-java-foundry` and `anthropic-java-google-cloud`. Any of them in use should be at 3.0.0 too. The release should also carry the fixes for the breaking changes that affect your code.